**We add repos and swap plugins pretty often. Does someone have to edit the Claude Tag Bundle by hand each time, or can code do it?**

Code can do it. A Bundle is a named set of access for Claude in Slack, and the Claude Tag API (beta, Claude Enterprise organizations only) both attaches and detaches Bundles and changes parts of them. The parts that you can change include:

- the instructions for Claude
- the GitHub repositories
- the plugins that the Bundle loads
- the credentials for outside services
- the allowed and blocked domains

There are limits. Some Bundles change only in claude.ai, a Bundle can be deleted only there, and no endpoint returns a credential's secret.